Dmitri's company uses Claude through AWS. He found a colleague's snippet for viewing the edit history of an agent's saved notes, but it points at `api.anthropic.com`, and he needs the address that matches his setup.

On Claude Platform on AWS, the beta List Memory Versions endpoint has its own host, and the AWS region is part of the host name:

```
https://aws-external-anthropic.$AWS_REGION.api.aws/v1/memory_stores/$MEMORY_STORE_ID/memory_versions
```

Dmitri fills `$AWS_REGION` with his region and `$MEMORY_STORE_ID` with the `memstore_...` ID of the memory store, the container whose version history he wants. The path after the host is the same as on the Claude API, and the method is GET. He keeps the headers `anthropic-version: 2026-10-21` and `anthropic-beta: agent-memory-2026-07-22`. The snippet's bearer token gives way to AWS SigV4 signing and an `anthropic-workspace-id` header.